**Watching a self-hosted agent while it is still working**

You have sent a task to a Claude Managed Agents (beta) session on a self-hosted environment, meaning the agent's tools execute on a machine you control. Inspecting the files that the agent wrote on the worker host tells you what was done once it is done. To follow the agent's progress live, use the Managed Agents feature built for real-time observation of a session, which is the session event stream.